**A colleague told me Popups Design & Copy - Automations.app also helps plan A/B tests, not just how the popup looks and reads. True?**

Your colleague is right. Beyond popup design and copy, the Claude marketplace listing for Popups Design & Copy - Automations.app says the plugin plans three things: targeting, accessibility checks and A/B tests (comparisons between two versions of a popup). The listing's verb for all three is "plan", so what it describes is planning help. That planning sits alongside the designs, copy and mobile-ready HTML previews that the plugin creates from a website URL and brand kit.